**One-value enums in the Claude API SDKs (version 2026-10-21)**

A one-value enum is an enum type with a single member, used for a required field that can hold only one value. In the move to Claude API version `2026-10-21`, the C#, Go, Java, PHP, and Ruby SDKs remove these types and make the fields constants. Nearly all of them are the `type` of a Managed Agents beta class. The JSON that each SDK sends and reads is the same as before. Optional fields keep their enum, for example the `type` of Java's `BetaManagedAgentsBashToolConfigParams`, PHP's `Anthropic\Beta\Environments\BetaPackages`, and Ruby's `Anthropic::Beta::BetaManagedAgentsGlobToolConfigParams`.